Replacing a tool's implementation partway through a run is possible in the Go SDK tool runner from Anthropic: add a tool with the same name as the existing one. The swap happens locally at once, so even a call Claude has already issued in the message currently in hand executes the replacement and not the original. Claude itself learns of the tool one step later, when the next request carries its complete definition. The method that does this is `AddTools`, available with the `inline-tools-2026-09-15` beta that you list in `Betas` yourself.

```go
runner.AddTools(dbQueryTool)
```